**Q: I set `disable_parallel_tool_use` with `auto` on Claude Sonnet 5.6 expecting one call every time, and got zero. What did I miss?**

That pairing sets a maximum of one call and no minimum. With `auto`, Claude chooses whether to call a tool at all, so zero is allowed. A guarantee of exactly one call needs a forcing type plus the flag:

```json
{"type": "any", "disable_parallel_tool_use": true}
```

Type `tool` with a `name` works in that pairing as well. Claude Sonnet 5.6 rejects both forcing types with a 400, so the exactly-one combination is unavailable there, and likewise on Sonnet 5.5, Opus 5.5 and 5.6, Fable 5.1 and 5.2, and Mythos 5.1 and 5.2. Keep `auto` with the flag, ask for the tool in the prompt, and retry on an empty result.